**Q: My app needs to receive events from Zoom. Which commands in the Claude plugin help with that?**

The Zoom plugin in `anthropics/knowledge-work-plugins` has two slash workflows for event delivery, one per mechanism.

`/setup-zoom-webhooks` sets up Zoom webhook subscriptions, signature verification and handlers. Its skill is at `skills/webhooks/SKILL.md`.

`/setup-zoom-websockets` sets up Zoom WebSocket event delivery, and its description carries a condition: it is meant for when WebSockets fit better than webhooks. Its skill is at `skills/websockets/SKILL.md`.

If you need to subscribe to events, verify signatures and write the code that handles them, the webhook command covers all three steps. Choose the WebSocket command when that form of delivery suits your app better.